**Q: How does a unit of agent work get from Anthropic into a container in the MongoDB cookbook's self-hosted sandbox?**

In the self-hosted sandbox of the MongoDB Atlas cookbook for Claude Managed Agents, a poller runs directly on the host: `ant beta:worker poll`. Each time the poller claims a work item, it calls the script named by its `--on-work` option, which is `on-work.sh`. That script uses `docker run` to start a container for the session, and the container's entrypoint is `ant beta:worker run`. A second script, `start.sh`, ties these together by building the image and then exec-ing the host poller with `--on-work on-work.sh`.